A customer with a failed compliance test needs a fix that suits its own cloud environment and can be applied right away. Step-by-step instructions, code snippets, solution templates and AWS CLI commands of that kind are generated automatically after Claude analyzes the issue and works out the customer's cloud environment. This process is the AI-powered remediation system that Vanta built for its trust management platform, as described in its Claude case study.